Renaming `baseline/` to something friendlier, or calling a round's diff anything other than `change.patch`, departs from the default layout used when hill-climbing a Claude-powered app on an eval (improving it through repeated change-and-rerun rounds). Names of files and of fields in that layout must match exactly. The reason is the component that consumes them: the `.claude/hillclimb/<flow>/` tree is read directly by the report generator.